A nightly job at an esports tournament organizer adjusts which notifications Anthropic sends, and one run failed with a `409`. It turned out that a teammate had been editing a different receiver at that same moment.

Organization webhooks, a beta managed through the Claude API's Admin API under `/v1/organizations/webhooks`, return `409` when another request changed the organization's endpoints at the same time. The conflict concerns the organization's endpoints as a whole, and the right response is to retry the request, again with the `anthropic-beta: webhooks-2026-10-07` header that the SDK and the CLI add automatically.

The job shouldn't treat every `409` as this case. The same status is returned when a request would make two enabled endpoints share a URL. If retries keep failing, the job's owner should list the endpoints and compare their `url` and `state` values.